**Section order of a Claude API latency optimization report**

A Claude API latency optimization report has six sections in this order:

1. Today's speed, taken from logs or given as "not measured yet"
2. Results
3. What was assumed
4. Where the time goes
5. What was tried
6. What's left, and the next step

The order of the sections is set, while the rest of the format stays flexible.